`--version` and `--cli-version` are two options of `scripts/build_wheel.py`, the script that builds wheels of the Claude Agent SDK for Python with the Claude Code CLI bundled. `--version` builds with a specific version, while `--cli-version` builds with a specific version of the Claude Code CLI.

```bash
# Build with specific version
python scripts/build_wheel.py --version 0.1.4

# Build with specific CLI version
python scripts/build_wheel.py --cli-version 2.0.0
```